A partnerships manager is collecting what enterprise customers say about working with AI providers, beyond how well the models perform. He wants a direct statement about the relationship itself. One comes from GitLab, which uses Anthropic's Claude models across its platform for software development, deployment and security. Taylor McCaslin, Group Manager of Product, Data Science AI/ML at GitLab, said in Anthropic's customer story: "Anthropic shares our values of privacy and transparency and are straightforward to work with. That's especially important for us as an enterprise organization that builds reliable software." The story adds that GitLab values Anthropic's commitment to transparency and privacy, and it calls this reliability essential as GitLab works to deliver stable, secure software development tools to its customers.